# MCP tunnels in Claude Enterprise: who does what on Kubernetes

Setting up an MCP tunnel in Claude Enterprise is shared work. An engineer deploys the tunnel stack, whose pods each run a tunnel client and a proxy, and an Owner (the Owner or Primary Owner role) performs the steps in claude.ai. For Kubernetes, the engineer can deploy with Helm, Argo CD, `kubectl apply`, or Kustomize, and runs the commands in bash or zsh. A Linux host follows a different path and uses Docker Compose.

The organization has to qualify first. It requests access to MCP tunnels from its Anthropic account team, and it needs the Enterprise plan, an Owner, and a location in a supported region. API key creation must be turned on too, since an Owner can't create the tunnel's tokens while it is off.

On the engineering side, the cluster needs capacity for three pods, each requesting 1 CPU and 1 GiB of memory. Two of them run, and the third slot is used when a rollout adds a pod. The required tools are `kubectl`, Helm 3.19 or later, cosign 3 or later, and OpenSSL 3.

The MCP servers behind the tunnel have three requirements of their own. They use the Streamable HTTP transport, they require OAuth, and they fit the limits for MCP servers.

Organizations that already have a research preview tunnel in claude.ai should read the procedure for upgrading from research preview before starting. The tunnel's page identifies this kind of tunnel: it displays a **Beta** badge or **Beta token**, or it lacks a **Connect tokens** section.